One token limit for the whole turn is the practice when three conditions meet: the platform is Claude Models on Google Cloud (Google managed), prompt caching is in use, and the client is the Python, Go, Java, or PHP SDK. If the first request sends 16000, each resuming request sends 16000 as well. Under other conditions, Resumable Messages (beta) lets a resuming request pick a new limit. A Java developer sets the value with `.maxTokens()`, a PHP developer with `maxTokens`, a Go developer with `MaxTokens`, and a Python developer with `max_tokens`.